**Q: When something blows up inside my MCP server, how much should I tell the client? I've been returning the full exception so that debugging is easier.**

Returning the full internal error goes against the security guidance in the MCP server best practices reference, which is part of the mcp-builder skill in the anthropics/skills repository. Its security section sets out four practices for error handling. An MCP server should not expose internal errors to clients. It should log security-relevant errors server-side. The error messages it does send should be helpful but not revealing. After an error, the server should also clean up its resources. In your case, that means replacing the raw exception with a message that helps the caller without disclosing the server's internals, and keeping security-relevant detail in your own logs.